A manual trigger check is the quick way to verify an Agent Skill after its optimized `description` has been written into `SKILL.md`. The author tries a few prompts by hand in an agent with the skill installed and watches whether it activates as expected. The skill counts as triggered if the agent loaded its `SKILL.md`, and as not triggered if the agent went ahead without consulting it. This is only a sanity check; running fresh labeled queries through an eval script is more rigorous.